**Q: My Claude Code mod has setup code in `session.start`. That fires exactly once per session, right?**

Not always. The `session.start` event runs when the session starts, before your first prompt, and it runs again each time the mod reloads. A mod is a Claude Code plugin with JavaScript or TypeScript event handlers called hooks, and reloads happen when you change its code during an interactive session started with `--plugin-dir`. Your setup code can therefore run several times in one session.

End the hook with `return next(e)` so the session starts as usual:

```javascript
on('session.start', async ($, e, next) => {
  // setup code goes here
  return next(e)
})
```

In that hook, `e` is the event's input and `next` hands it to the other mods and then to Claude Code. Use Claude Code v2.1.287 or later.